**Q: My Claude Code plugin's `config.json` might not always be there. What's a sensible way for a command to handle that?**

Check for the file first. Among its best practices, the plugin-dev plugin's command-development reference recommends validating that a plugin file exists before loading it. Its example allows `Bash(test:*)` and `Read`, runs `test -f` against the path, and tells Claude what to do in either case:

```markdown
---
description: Use plugin config if exists
allowed-tools: Bash(test:*), Read
---

!`test -f ${CLAUDE_PLUGIN_ROOT}/config.json && echo "exists" || echo "missing"`

If config exists, load it: @${CLAUDE_PLUGIN_ROOT}/config.json
Otherwise, use defaults...
```

The bash line prints "exists" or "missing". `${CLAUDE_PLUGIN_ROOT}` is the plugin directory's absolute path. When the config is present the command loads it, and otherwise it falls back to defaults.